The `x-zm-signature` header on a Zoom webhook is checked against an HMAC-SHA256 hash that the receiver computes. As shown in the Zoom plugin's `setup-zoom-webhooks` skill, the receiver joins `v0`, the request timestamp and the request body with colons into `v0:{timestamp}:{body}`, hashes that string with the webhook secret, and takes a hex digest. The header must equal `v0=` followed by the digest.

```javascript
const payload = `v0:${timestamp}:${body}`;
const hash = crypto.createHmac('sha256', WEBHOOK_SECRET)
  .update(payload).digest('hex');

if (signature !== `v0=${hash}`) {
  return res.status(401).send('Invalid signature');
}
```